**Python SDK, Claude Platform on AWS. How do I reach the HTTP headers and still get the message object?**

Call the method through `with_raw_response`, read the headers from the result, then parse it:

```python
from anthropic import AnthropicAWS

client = AnthropicAWS()

response = client.messages.with_raw_response.create(
    model="claude-opus-5-6",
    max_tokens=1024,
    messages=[{"role": "user", "content": "Hello!"}],
)

aws_id = response.headers.get("x-amzn-requestid")
anthropic_id = response.headers.get("request-id")
print(aws_id, anthropic_id)

message = response.parse()
print(message.content)
```

`AnthropicAWS` is the platform-specific client, which is in beta. The `x-amzn-requestid` header holds the AWS request ID, indexed in CloudTrail and meant for AWS tooling and AWS support. The `request-id` header holds the Anthropic request ID, for Anthropic support. Calling `response.parse()` turns the raw response into the message, so you lose nothing by going through the raw path.